Every MCP Working Group has to write down which decisions it can make and at what level of authority, pairing decision types with levels such as WG Leads, WG consensus or Core Maintainer approval. Interest Groups can skip this, because nothing they decide is binding. In the Model Context Protocol charter template from SEP-2149, a Final process proposal created 2025-01-15, this record goes under the heading "Authority & Decision Rights", one of the parts labeled "(WG only)".